**`user.account_id` in Cowork monitoring**

`user.account_id` is one of the standard attributes on the OpenTelemetry events that Cowork exports for Team and Enterprise organizations. It holds the user's account ID in the tagged format that matches Anthropic admin APIs, for example `user_01BWBeN28...`. It is a separate field from `user.account_uuid`, which holds the account's UUID. The attribute is sent on first-party deployments only, so events from third-party deployments don't have it.